`references/style-guide.md` in the `code-standards` skill of the sample `code-quality` plugin (plugin-dev, anthropics/claude-plugins-official) gives two Python rules. Imports are ordered standard library, then third-party, then local, and all function signatures use type hints. For Go, Rust and Ruby it points to `references/go-style.md`, `references/rust-style.md` and `references/ruby-style.md`.

```python
import os
import sys

import numpy as np
import pandas as pd

from app.models import User
from app.utils import helper
```